How much work is the step from Claude Opus 5.5 to Claude Opus 5.6? A developer of a screenwriting assistant asks this while planning a sprint. His app uses the Messages API, and it lets writers go back and reword a message they sent earlier in the conversation.

Much stays the same. Claude Opus 5.6 has the same prices as Claude Opus 5.5, and the app's settings for thinking and tool choice carry over. On the Claude API the model ID changes from `claude-opus-5-5` to `claude-opus-5-6`.

Two checks come first. One is the data retention requirement of Claude Opus 5.6, which requests must meet. The other is whether the code edits earlier turns, and the rewording feature does exactly that. When thinking blocks are sent back to Claude Opus 5.6, earlier turns must stay unchanged, or the request can return a 400 error.